**Which organization ID should I join on across Compliance API records?**

*I'm loading organizations, chats and Activity Feed events into a warehouse, and I see several ID-looking fields. Which one is the key?*

Use the `uuid` from the List organizations endpoint (`GET /v1/compliance/organizations`) of the Claude Compliance API. It is the canonical identifier for downstream lookups. Activity Feed, chat, project, and session records carry the identical value in `organization_uuid`, so you can join `uuid` to `organization_uuid` directly with no conversion. That value is also what goes into the `{org_uuid}` path parameter on per-organization endpoints. For an organization whose `uuid` is `91012d09-e48b-438e-a489-1bebfd8fa6f9`, the users path is `/v1/compliance/organizations/91012d09-e48b-438e-a489-1bebfd8fa6f9/users`.